**Q: Am I right that the n8n plugin for Claude can search projects and folders, not just workflows? And is there anything for credentials?**

You're right about projects and folders. The n8n plugin for Claude includes `search_projects` for searching projects and `search_folders` for searching folders, in addition to `search_workflows`, which covers workflows. Credentials have a tool as well: `list_credentials` lists them. It is the one tool on the plugin's Claude marketplace page with credentials in its name. Projects also show up in the listing's description, which says you can "search and manage resources like workflows, data tables and projects" in your n8n instance.